The `hiring-review` skill in Anthropic's employment-legal plugin (claude-for-legal repository) sets an order for restrictive covenant analysis. Claude is to apply the company's house policy first, found in `~/.claude/plugins/config/claude-for-legal/employment-legal/CLAUDE.md`, and ask "does this hire even get one?" Some companies use covenants selectively, the skill observes. Only after that does Claude research the overlays that the employee's jurisdiction adds.